**The CMEK error you answer with a retry**

Sending the request again is the right first response when Anthropic reports that it couldn't reach your workspace's customer-managed encryption key (CMEK). Should the failure persist, confirm in your key management service that the key is available, or get in touch with Anthropic support. You can recognize this situation by its HTTP status, 503, and by its error name, `cmek_key_unreachable`.